**Which API lets me stop polling?**

*Total beginner question. I want my server to be told when something big changes rather than checking in a loop. Which part of Claude Platform does that, and must I pick a special model?*

What you're describing is webhooks: notifications of major state changes, such as a session going idle or terminating, sent to an HTTPS endpoint you register. The API listed as supporting them is the Managed Agents API, on the Claude API and Claude Platform on AWS.

No special model is needed. Support is listed for all models, and webhooks are in beta on every one of them. Each event gives you a `type` and an `id`, and you fetch the full object with a `GET` call.